Knowing which parts of Claude's output deserve the closest review, and which prompts need more refinement, comes from seeing how Claude performs on tasks you care about. A feel for collaborating with Claude on that work grows from the same exercise. Both result from having Claude redo something you completed earlier and comparing the two versions, a practice that Claude Academy's Claude 101 course calls lightweight evaluation.